Ninety days from the initial report is the longest that Anthropic asks a reporter to hold back public disclosure of a vulnerability in its plugin for financial advisors. The wait is shorter if a fix is released before those 90 days are up, since the earlier of the two events applies. For its part, Anthropic states that a security advisory will be published on GitHub once a fix is available. These are the coordinated disclosure terms in SECURITY.md of anthropics/claude-for-financial-advisors, the Claude for Financial Advisors repository.